**Q: In Claude for Government, can I switch on Code in Claude Desktop for just our engineering group and nobody else in my organization?**

Yes. Code in Claude Desktop is a simple-value setting, meaning the most specific level that sets it wins. Open your organization's Config page (**Settings > Config** in the admin portal) and turn the feature off. Then, on that same page, choose the engineering group in the scope bar, which shows whose settings you are editing, and turn the feature on. The group must be a directory group that your identity provider has pushed over SCIM, or it won't appear in the scope bar. Only one group's settings apply to each person, so an engineer whose higher-priority group has configuration gets that group's settings instead.